Handling for `invalid_grant` belongs in the refresh code of any app that stores Sign in with Claude (beta) refresh tokens. The reason is that Anthropic doesn't notify the app when a sign-in connection ends, meaning the lasting link between the app and a user's Claude account. This holds whether the user unlinked the app on claude.ai or the connection ended some other way. When the error arrives, the app treats the user as signed out.